Ten turns into planning a wedding menu, a caterer's connection drops while an answer is streaming. Noor built this chat app on the Claude Messages API, and her recovery code came from a single-question example. It sends just two user messages: the latest question, and the saved text with a request to continue.

That two-message shape is complete only when the conversation consists of one question. In a longer chat, the new request also needs the earlier messages, where the caterer gave the guest count and ruled out seafood. Noor's resume request should therefore hold the earlier conversation in `messages` as well as the latest question and the user message with the saved text that asks Claude to continue from where it left off.

She then streams the rest, joins the two parts, and replaces the text on screen. This approach works for text only, on Claude 4.6 and later models.